**Does `session.thread_status_idle` mean my subagent is done?**

*I've been treating idle as success in a Managed Agents multiagent session.*

Idle alone doesn't tell you that. In Claude Managed Agents (beta), `session.thread_status_idle` means that the thread, the event stream in which one agent runs, is either awaiting input or paused at the session's shared budget. The budget case shows up as `stop_reason: budget_reached`.

To learn why the thread went idle, inspect the event's `stop_reason`. It has the same shape as `session.status_idle.stop_reason`, so the logic you already use for the session-level idle event applies here too. The event also includes `session_thread_id` and `agent_name`, which identify the thread and its agent. If you skip the `stop_reason` check, a budget pause gets recorded as a success.